Firmware on a greenhouse controller has to ask Claude for a plain-language daily summary. The device has only a minimal networking library, so the developer types every request line by hand and wants to know which ones cannot be skipped.

A direct HTTP request that calls Claude through the Claude API needs three headers:

```http
POST /v1/messages
Host: api.anthropic.com
Authorization: Bearer <token>
anthropic-version: 2026-10-21
content-type: application/json
```

`anthropic-version` names the API version, with `2026-10-21` as an example value, and it is always required. So is `content-type`, set to `application/json`. In `Authorization`, `<token>` is an access token or a Developer API key. This is the only header of the three that may be left out, and only when `x-api-key` is set. One more header, `anthropic-workspace-id`, becomes required if the Developer API key is scoped to the organization.